**Briefing: the CrossBeam session at Code with Claude**

One of the Code with Claude sessions listed on claude.com is about CrossBeam, an AI permit review system, and about the method used to decide what that system should do. The session page is at claude.com/code-with-claude/session/sf-ext-listen-first-then-keep-thinking.

*The builder.* The session description says that the person behind CrossBeam is a personal injury lawyer who had zero coding background. By the same account, this lawyer won the Claude Code Global hackathon.

*The product.* CrossBeam is described as an AI system for permit review. After the hackathon win, the lawyer took it to production city pilots, according to the description.

*The method.* The session calls its approach "listen first" and presents it as a method for knowing what to build. The description states the practice in one sentence: "Every feature traces to a recorded conversation with a domain expert." A domain expert is a person with specialist knowledge of the field that a product serves. The claim covers every feature of CrossBeam, and it specifies that the conversations were recorded, so each feature can be traced to a particular exchange with such an expert.